A logistics company is connecting its internal shipment-tracking tools to Claude. The infrastructure engineer wants to use certificates that the company issues itself. She uploads the certificate authority (CA), sees no error, and marks the ticket as done.

That ticket was closed too early. When an organization brings its own certificates to an MCP tunnel in Claude Enterprise, Anthropic sets requirements for the CA certificate and separate requirements for any server certificate issued from it. A successful upload doesn't prove that the CA meets all of them. An intermediate CA, for example, uploads without an error, and then each request fails when the tunnel has no other CA. The engineer should compare the CA with the requirements, such as being a private, self-signed root dedicated to the tunnel, and also check any server certificate that she issues from it.